A front-end developer named Wen has a route folder literally called `[slug]` inside `app`, holding `page.tsx`. She wants to stop commands run by Claude Code from writing there and wonders how to spell such a name.

In Claude Code's `sandbox.filesystem` lists, which allow or block paths for sandboxed commands, she writes the directory name just as it appears, brackets included. No trailing `/**` is needed and she should leave it off, because the entry already covers everything beneath the directory:

```json
{
  "sandbox": {
    "filesystem": {
      "denyWrite": ["./app/[slug]"]
    }
  }
}
```

On macOS, Linux and WSL2 alike, `app/[slug]` must already exist when the sandboxed command starts. In every list on macOS, and in `denyRead` and `allowRead` on Linux and WSL2, the brackets also act as a pattern, matching one-character names like `app/s`.